Covered Model requests for customers who aren't eligible for zero data retention (ZDR) have to wait until their Claude Console workspace has 30-day retention. The reason lies in how the organization's setting spreads. Accepting the Platform Zero Data Retention terms makes the Covered Models named in them usable in every ZDR workspace the organization has, even the default one. A newly created workspace is no exception, since it follows the organization's setting when the organization has Legacy ZDR.